**`session.id` in direct-provider deployments**

`session.id` is the span attribute that isolates one Claude for M365 session when the add-in runs as a direct-provider deployment on Amazon Bedrock, Google Cloud Vertex AI, Microsoft Foundry, or an LLM gateway. At the custom OpenTelemetry collector, filter the `agent.query` spans (one root span per turn) by `session.id`, and read `document.url` to identify the file. From there, follow each turn's trace ID to its `agent.tool_execution` spans, exactly as a Claude Enterprise administrator would.